Olu leads a firmware team with one firm instruction for Claude Code: never hand-edit the generated driver files. He wrote it as a rule with `paths:` frontmatter, so it loads alongside matching files. In long sessions he finds himself retyping it whenever the conversation has been condensed.

Claude Code loads such path-scoped rules into the conversation history on demand. Compaction, which summarizes that history to fit the context window, can summarize them away.

Olu has two ways to keep the rule across compaction:

1. Put it in the project-root `.claude/rules/` directory without `paths:` frontmatter.
2. Move it into the project-root CLAUDE.md.

Either works, because Claude Code reloads unscoped rules and the project-root CLAUDE.md from disk after compaction. Placing the rule in a subdirectory's CLAUDE.md or `.claude/rules/` wouldn't help, since those files also reload only on demand.